Picture a support tool that asks Claude ten separate questions about one product manual, each in its own API call. Re-uploading the manual ten times is avoidable. The tool can upload it once, keep the identifier that comes back, and cite that identifier inside a content block of every Messages API request. On Claude Platform, the feature built for this pattern is the Files API, and the field that carries the identifier is `file_id`.